A pull request for a TypeScript crossword-hint service adds code to notice when the backup model answered and to brace for a "not found" error on the following turn. The service requests `claude-sonnet-5-6` on the Claude API and lists `fallbacks`, the server-side fallback setting.

The added code duplicates the SDK thread helper for message threads (beta). A thread keeps one model, so the API doesn't store a turn that a fallback model wrote. The helper spots such a turn by a `fallback_message` entry in `usage.iterations` and keeps the response. On the next turn it sends the full conversation in a new create request with the same `model` and `fallbacks`, without waiting for a 404.

Expect full-size requests on every turn while a fallback model keeps answering, since none of those turns are stored. Continue requests with only new messages return after the requested model responds.